**Q: If I grant the Privacy permission to a custom role in Claude Enterprise, can that person also set up Microsoft sensitivity labels? Seems like a privacy thing.**

They can't. The Privacy admin permission, at View or Manage, is what a custom role needs to open the Data and privacy page in organization settings on Claude Enterprise plans. Sensitivity labels fall outside it. Connecting a Microsoft Entra tenant and choosing which labels to block remain Owner-only tasks.

With Privacy set to "Can manage," the member can edit retention periods, run data exports, change sharing settings, and configure geolocation and US-only inference. For the label setup, an Owner or Primary Owner has to step in.